A weather-data provider's developer knows the company's Slack workspace as `T01ABCD2EFG`, but the Terraform block for Claude's workspace-wide settings expects a different identifier, one beginning with `slws_`.

Terraform can find it. Anthropic's provider includes a data source that takes Slack's own workspace ID in `find_one_by` and finds Claude Tag's `slws_` ID. The data source and the resource share a type name, and the first feeds the second:

```hcl
data "anthropic_beta_claude_tag_slack_workspace" "main" {
  find_one_by = {
    slack_workspace_id = "T01ABCD2EFG"
  }
}

resource "anthropic_beta_claude_tag_slack_workspace" "main" {
  id = data.anthropic_beta_claude_tag_slack_workspace.main.id

  settings = {
    enabled = true
  }
}
```

The workspace must already be set up. Its first apply permanently clears stored settings missing from `settings`, which can turn Claude on or off, so list each one to keep. The Claude Tag API is in beta for Claude Enterprise organizations only.